Counsel for a mining company names seven custodians, the people whose records fall under a legal hold, and a developer must export only their claude.ai chats in creation order.

The user-filtered Compliance API chat list for Claude Enterprise fits, since it accepts 1–10 `user_ids[]` values obtained from List organization users. This request shows one of them:

```bash
curl --fail-with-body -sS -G \
  "https://api.anthropic.com/v1/compliance/apps/chats" \
  -H "x-api-key: $ANTHROPIC_COMPLIANCE_ACCESS_KEY" \
  -H "anthropic-version: 2026-10-21" \
  --data-urlencode "user_ids[]=user_01WxYzAbCdEfGhJkMnPqRsTu" \
  --data-urlencode "created_at.gte=2025-06-01T00:00:00Z"
```

This form always sorts by `created_at`, and passing `order_by=updated_at` returns a 400 error. It pages in both directions through `after_id` and `before_id`. It is also the only form in which `project_ids[]` filtering is available. Adding any `updated_at.*` bound is deprecated, with a 400 rejection after September 22, 2026.